An application may want to show the cost, or ask for approval, before tools that already ran for a refused Claude request are run a second time. Recovery for fallback credit (beta, `fallback-credit-2026-07-01`) leaves room for that choice. Retries on another model that carry the refusal's token go ahead, but the tokenless one would repeat the tool work, so it is never queued. When the final token retry is rejected with a 400 error, the application's own code receives that error. What triggers this shorter sequence is a content block of type `mcp_tool_use` or `server_tool_use` in the refused response.